An angel investor is skeptical of startup advice that comes without examples. Before forwarding a guide on building with AI to the founders she backs, she wants to know whether it includes accounts from real companies and which ones appear.

Anthropic's "The founder's playbook: Building an AI-native startup," published on May 14, 2026, features founder stories. Anthropic names five of the companies: Ambral, Anything, Carta Healthcare, HumanLayer, and Vulcan Technologies. The list ends with "and more," so these five are not the complete set. The stories sit alongside the playbook's exercises, frameworks, and prompts for using Claude, which cover the Idea, MVP, Launch, and Scale stages of the startup lifecycle. The investor can tell her founders that the playbook pairs its practical guidance with stories from other founders.